# Migration checklist: moving a Claude Managed Agents workload to a self-hosted sandbox

By default, Claude Managed Agents (beta) provisions a container per session, and the agent's bash commands, file operations and code execute there. A *self-hosted sandbox* moves that tool execution into your own infrastructure or VPC. Work through these items before switching.

1. **Select the self-hosted type.** The configuration is:

   ```
   config: {type: "self_hosted"}
   ```

2. **Provide the key and start a worker.** The setup uses `ANTHROPIC_ENVIRONMENT_KEY`. Run the worker from the SDK with `EnvironmentWorker.run()`, or from the `ant` CLI:

   ```
   ant beta:worker poll
   ```

3. **List the credentials the agent depends on.** *Vaults* are where Managed Agents stores credentials, including MCP auth and API keys for CLIs and SDKs. A vault credential has one of three types: `mcp_oauth`, `static_bearer` or `environment_variable`. Note which type each dependency uses today.

4. **Revisit every `environment_variable` credential.** This type is the normal answer when an agent calls a non-MCP API or a CLI that needs a secret, and the value is substituted at egress. Self-hosted sandboxes are a case where that approach doesn't fit. The replacement is to expose the call as a custom tool, so that the secret stays on the host side.

5. **Check memory stores.** If the agent keeps persistent memory across sessions, it does so through a store attached as a `memory_store` session resource. On a self-hosted sandbox the SDK worker syncs a local copy of that store. Memory stores support preconditions, versions and redaction, and their endpoints take the `agent-memory-2026-07-22` beta header, which the SDK sets on `client.beta.memory_stores.*` calls.